**Briefing: Anthropic's guide to large code migrations with Claude Code**

*What was published.* On July 16, 2026, Anthropic released "How Anthropic runs large-scale code migrations with Claude Code," a step-by-step guide to running large code migrations with AI agents. It lays out the six-step process that Anthropic says it now uses, drawn from what its own migration projects taught it.

*What the term means.* The guide defines an AI code migration as the use of AI agents to port a production codebase to a new language or framework. Engineers do not translate files by hand. They write migration rules and verification loops, and the agents translate, compile, and test until the new code behaves like the original. Anthropic says this compresses multi-year projects into weeks.

*The evidence behind it.* Anthropic reported that in the month before publication, individual developers at the company had migrated 10 code packages, each consisting of tens to hundreds of thousands of lines of code. They worked with Claude Fable 5, Claude Opus 4.8, and dynamic workflows. The guide covers two examples in detail: Jarred Sumner's port of Bun from Zig to Rust and Mike Krieger's port of a Python codebase to TypeScript.

*The central idea.* Anthropic states its core insight this way: "you don’t fix the code. You fix the process (loop) that produced the code."

*What readers can use.* Anthropic also offers a Migration starter kit. It comes with a caveat: the kit is a generalized template of the process, and neither the Bun port nor Krieger's port actually ran on it.